**What are the carve-outs in Legacy ZDR, and where's the full list of what Anthropic still keeps?**

Legacy zero data retention (Legacy ZDR) is a data handling arrangement for the Claude API under which Anthropic does not store customer prompts or responses at rest after the API response is returned. It has two exceptions: storage needed to comply with law, and storage needed to combat misuse.

For what Anthropic still retains under a ZDR agreement, read its zero data retention article on privacy.claude.com:

https://privacy.claude.com/en/articles/8956058-i-have-a-zero-data-retention-agreement-with-anthropic-what-products-does-it-apply-to

When you describe Legacy ZDR to others, include both exceptions and the fact that it concerns prompts and responses at rest.